**Which Claude deployments can retry refusals in the SDK?**

Twelve models are covered: `claude-haiku-5-5`, `claude-sonnet-5-5`, `claude-sonnet-5-6`, `claude-opus-5`, `claude-opus-5-5`, `claude-opus-5-6`, `claude-mythos-5`, `claude-fable-5`, `claude-mythos-5-1`, `claude-fable-5-1`, `claude-mythos-5-2`, and `claude-fable-5-2`. You can reach the feature through Microsoft Foundry, Claude Models on Google Cloud in its Google managed or Anthropic managed form, Claude Platform on AWS, Amazon Bedrock including bedrock-runtime, or the Claude API itself. On all of them the status is beta. The feature is client-side refusal fallback, in which SDK middleware resends a request that ended with `stop_reason: "refusal"`.